A marketing manager at a furniture retailer has to tell his director two things on Monday: which channels brought in visitors and money, and which search terms people clicked to reach the site. Those answers usually sit in two different Google tools.

The Windsor.ai for Web Analytics plugin for Claude reports on both, according to its marketplace listing. From Google Analytics 4 it reports sessions, users, engagement, key events and revenue, broken down by channel and by landing page. From Google Search Console it reports clicks, impressions, CTR (click-through rate) and position, broken down by query and by page. The manager can therefore ask Claude for revenue by channel, which is a Google Analytics 4 question, and follow it with clicks by query, which is a Search Console question, using the same plugin.